A developer at a freight company has Claude pull shipment details out of carrier emails and return them as JSON that follows a fixed schema. She wants a signal from the API itself for the uncommon case where the output doesn't fit that schema, so that her code can react before the data moves on.

The Claude Messages API has a stop reason for this. Every successful response includes a `stop_reason` field that says why Claude stopped generating, and the value `schema_enforcement_failed` marks the rare response that doesn't match your schema. It applies to requests that use structured outputs or strict tool use. Models later than Claude 5.5 can return it.

```python
if response.stop_reason == "schema_enforcement_failed":
    print("Output did not match the schema")
```

A response flagged this way should be discarded, and any tool calls in it should not be run.